The Claude Compliance API sends `API key has expired.` with status 401 and type `authentication_error` once the expiration date of a Console Admin API key (`sk-ant-admin01-...`) has passed. Resending the request with the same key does not help. Create a new key and switch the integration to it. The message relates to Console Admin API keys because Compliance Access Keys (`sk-ant-api01-...`) are not given an expiration date when they are created.